**Choosing a credential for List Plugin Versions**

List Plugin Versions (`GET /v1/organizations/plugins/{plugin_id}/versions`) belongs to the Claude Plugins API. Before picking a key, confirm eligibility: only Claude Enterprise organizations have this API. It is unavailable to Claude Platform (Claude Console) organizations and to any organization with HIPAA readiness enabled.

Three combinations of key and scope are accepted:

| Key type | Scope | Condition |
|---|---|---|
| Admin API key | `read:plugins` | None |
| Admin API key | `read:org_audit` | None |
| Compliance Access Key | `read:compliance_org_data` | Only while the Compliance API is enabled |

*Do you need only the organization in which the key was created?* Any of the three works. You can omit the `organization_id` query parameter, provided that the key has an organization of its own.

*Do you need to read a child organization from a parent?* Use a `read:org_audit` or `read:compliance_org_data` key that was created for all of the parent organization's linked organizations. Such a key can set `organization_id` to one of that parent's children and read it in place of the organization where the key was created. The value may be the child's UUID or its `org_`-prefixed ID.

*Were you planning to reach another organization with a `read:plugins` key?* That fails. Every key outside the parent-wide case may put only its own organization's ID in `organization_id`, and naming a different one produces a 404.

*Does the key lack an organization of its own?* Then `organization_id` is required on every request that it makes to this endpoint.